**Beta header for code execution**

*Do I still have to send `code-execution-2025-05-22`? It's in an old snippet I copied.*

Not with a current version. That beta header went with the legacy, Python-only tool type `code_execution_20250522`. The current versions of the Claude API's code execution tool, Claude's sandbox for Bash commands and file operations, are `code_execution_20250825` or later, and they require no beta header.

Check the tool type in your snippet as well, since code carrying that header may also name the legacy type. A current tool definition, as passed to `client.messages.create` in the Python SDK, looks like this:

```python
tools=[{"type": "code_execution_20250825", "name": "code_execution"}]
```